**Q: Why do some rows in the Claude Enterprise user cost report say "Deleted User", some have a null name, and one says "Claude Security"?**

Each comes from a different rule for `actor.name` in the legacy `GET /v1/organizations/analytics/user_cost_report` endpoint (Claude Enterprise plan, API key with `read:analytics` scope):

- `"Deleted User"` appears when the account itself was deleted, or when the user is no longer a member of the organization or its associated organizations and the organization chose to hide removed users' names.
- Otherwise removed users keep their name, unless `email_address` is withheld, in which case the name is null too.
- Null also appears when the user never set a name.
- System-minted service accounts show the service name, such as `"Claude Security"`, or null.